**Q: Where do I see how Claude Tag is set up in a channel? I can't find the settings.**

A: Open the channel's Configure page. To get there, find any reply from Claude in that channel and click the Configure link under it. The page is where Claude Tag's connections, memory, channel instructions, untagged replies and routines are visible and can be managed. Each channel has its own Configure page, so use a reply from the channel you care about. To open the page, you need to be a full member of the channel and signed in to your organization's Claude account. What you can change there depends on how your organization has set it up.